**Q: So I was reading through the RAG cookbook in claude-cookbooks, and I think the notebook used Claude Haiku but the Promptfoo evaluation is meant for trying other models too. Is that the idea?**

That matches what Anthropic's Retrieval Augmented Generation (RAG) cookbook describes. The tutorial notebook, `guide.ipynb`, used Claude Haiku with default sampling settings. For the end-to-end evaluation, the cookbook uses Promptfoo to experiment with different models. This is possible because Promptfoo can connect to many different LLMs from different platforms, which it calls providers. Providers are one of the sections defined in `promptfooconfig_end_to_end.yaml`, and Promptfoo documents them at https://www.promptfoo.dev/docs/providers.